**Q: Simplest ways to shrink Claude API input?**

Two direct ones. First, go through the prompt and delete whatever the task doesn't use, such as instructions for a feature this request never touches. Second, send images at the resolution the task needs instead of something larger.

Both reduce input tokens, and each uncached input token adds to time to first token on every call that carries it. Expect a speed gain mainly where the first-token wait is what matters; where the whole task is the wait, most time usually goes to output and trimming mostly saves cost. Trimming changes what the model sees, so confirm on your eval that answers hold up, and make edits to `system` or `tools` between conversations.